The IT administrator of a hospital is writing a tool to keep Zoom Phone's records of shared spaces up to date as wards open, change and close. The Zoom Phone API handles these through its Common Areas tag, which is inventoried in `skills/rest-api/references/phone.md`, part of the partner-built Zoom plugin in Anthropic's knowledge-work-plugins repository.

The collection path lists and adds common areas, and a path with an ID works on one at a time:

```
GET    /phone/common_areas                  listCommonAreas
POST   /phone/common_areas                  addCommonArea
GET    /phone/common_areas/{commonAreaId}   getACommonArea
PATCH  /phone/common_areas/{commonAreaId}   updateCommonArea
DELETE /phone/common_areas/{commonAreaId}   deleteCommonArea
```

For a new ward she sends POST to the collection. To read the details of an existing one she uses GET with its `commonAreaId`, to change it she uses PATCH, and to remove it she uses DELETE. All paths sit under `https://api.zoom.us/v2`.